**`budget_reached` and `retries_exhausted` belong to the developer's code**

`budget_reached` and `retries_exhausted` are idle stop reasons in Claude Managed Agents (beta) that a basic loop following dynamic workflow runs does not act on. Like `requires_action`, they reveal nothing about whether the agent has read a run's ending notice, the server's message that the run is over. The loop simply keeps waiting. The Python SDK comment marks where handling has to be added:

```python
case "session.status_idle":
    if not open_runs and event.stop_reason.type == "end_turn":
        break
    # Any other idle: still waiting. Handle budget_reached and retries_exhausted here.
```